Before her team adopts a currency analysis workflow, a quantitative developer reads its command file. It lists steps and tool names, and she wants to know where the reasoning about carry risk is kept and where the tools are documented.

The `/analyze-fx-carry` command of the partner-built LSEG Financial Analytics Plugin, in the GitHub repository anthropics/financial-services, points to two other places. For domain knowledge on carry frameworks and risk metrics, it refers to the **fx-carry-trade** skill. For the available tools, it refers to CONNECTORS.md. The command file itself holds the workflow for evaluating an FX carry trade on a currency pair, using LSEG FX pricing, forward curve, volatility surface and historical data tools. She opens the fx-carry-trade skill to review how carry and its risks are framed, and CONNECTORS.md to check which tools are available.